Legal Brain Agent, a legal-specialized AI agent available as a plugin on the Claude marketplace, searches across several kinds of information sources. Its listing names statutes, case law, books and guidelines among them, written in Japanese as 法令・判例・書籍・ガイドライン. Beyond this cross-search, the agent autonomously carries out complex research and tasks, drawing on a Japanese legal database that users reach directly from Claude.